**Why the deployment now contains a platform-specific program**

After upgrading a dependency, build engineer Tomasz notices that his agent service launches a compiled executable where he expected a JavaScript file. His packaging script, which used to copy only JavaScript, now looks suspect.

The explanation is version 0.2.113 of the Claude Agent SDK for TypeScript. That release changed what the SDK starts when it runs an agent. Earlier versions spawned bundled JavaScript, and from 0.2.113 the SDK spawned a native Claude Code binary instead. The binary was delivered through a per-platform optional dependency, that is, a separate optional package for each platform.

For Tomasz, this means the program his service launches comes from that optional dependency. His packaging should carry the binary for the platform where the service runs, and it should stop assuming that Claude Code ships as bundled JavaScript inside the SDK.